Inside `schedule`, a Claude Managed Agents scheduled deployment (beta) takes a cron `expression` and a `timezone`, which together decide when the agent starts its sessions. The C# and Go SDKs name them `Expression` and `Timezone`, within `Schedule`. Granularity goes down to the minute and no further. A schedule object looks like this:

```json
{"type": "cron", "expression": "0 20 * * 5", "timezone": "America/New_York"}
```